Before starting on a bug, Dele wants his coding sessions to read tickets from the team's issue tracker. He opens the plugin's page first thing, with no session started, and can't click the button that would log him in.

The order is the problem. The tracker is a remote MCP (Model Context Protocol) server that a plugin brings to Claude Desktop on 3P, and in **Code** the **Connect** button is available only while a local Code session that loads the plugin is running.

Dele should start such a session, then go to **Plugins**, select the plugin, find the server's row under **Connectors**, and click **Connect**. The resulting sign-in covers local Code sessions. For chats and tasks in the rest of Claude Desktop, he signs in separately.